**Q: After I pushed a small MDM profile with a proxy key to Claude Desktop on 3P, some values from users and from our server seem to be ignored. Is that a bug?**

It can be intended behavior. When `egressProxyUrl` (the HTTP proxy URL) or `egressProxyPacUrl` (the proxy auto-config file URL) sits in an MDM profile that holds only app-behavior keys, Claude Desktop on 3P ignores user or server values that could undo that proxy key. The rule covers values that could undo the key, under that kind of profile. If your organization relies on any of those values, set them in MDM so that the app applies them.